**Q: I've got the ID of one memory in a Bedrock memory store. Surely I don't have to list everything in the store and filter it myself? I'm using the Anthropic Go SDK.**

Listing isn't needed. The beta method `client.Beta.Bedrock.MemoryStores.Memories.Get` in anthropic-sdk-go retrieves a single memory directly. Pass it a context, the memory's ID as the `memoryID` string, and an `anthropic.BetaBedrockMemoryStoreMemoryGetParams` value.

```go
// params is an anthropic.BetaBedrockMemoryStoreMemoryGetParams
memory, err := client.Beta.Bedrock.MemoryStores.Memories.Get(ctx, memoryID, params)
if err != nil {
	return err
}
```

The request it makes is `GET /v1/memory_stores/{memory_store_id}/memories/{memory_id}`, and the result is `(*anthropic.BetaManagedAgentsMemory, error)`. The URL path contains both the store ID and the memory ID, but the only positional string argument is `memoryID`.